Is it fine to reuse a Claude fan-out script outside your own experiments as it stands? Not when its shell access is unisolated. In that design, every command the model writes executes straight on the computer running the script, so a sandbox has to be added before the code serves any broader purpose. This describes the Python orchestration mode example for the Claude API, where a mode switch makes the agent spread substantive work across subagents. Its minimal size is deliberate, and its scope is local experimentation.